**Worked example: a non-lawyer issues a hold**

A user whose Role is recorded as Non-lawyer under `## Who's using this` in the `litigation-legal` plugin's `CLAUDE.md` has received a demand threatening suit. The matter has been through intake under the slug `supply-dispute`. The user runs the plugin's `legal-hold` skill, from Anthropic's anthropics/claude-for-legal repository:

```
/legal-hold supply-dispute --issue
```

The skill collects six inputs: scope, custodians (the people likely to hold responsive material), date range, systems, urgency and effective date. The date range usually starts at the triggering event or earlier and runs through the present and onward. A demand with a threat of suit, like litigation already served, means that the skill wants the notice out the same day.

Before issuance, Claude is told to research the preservation rule. That means identifying the jurisdiction and the duty's source (common law, rule of civil procedure, regulatory obligation or contract), confirming the operative trigger, scope and sanctions standards, citing primary sources and flagging the forum. If uncertain, Claude is to say so and get outside-counsel sign-off first.

Scoping and drafting can proceed, but sending needs an explicit yes to the question of whether an attorney has reviewed the hold. The skill asks because scope, custodians and timing form the record the company is judged on if spoliation is argued later.

This user answers no. The skill calls for a 1-page brief to bring to an attorney: the matter and trigger, proposed scope and custodians, the forum-specific preservation rule, known spoliation exposure, what could go wrong (too broad or too narrow), and what to ask. To find a lawyer, it recommends the professional regulator's referral service as fastest, such as the state bar in the US.